# Code review: a deny list in Claude Code's settings.json

**Proposed change**, described by its author as "stop Claude from reading our secrets and from running curl":

```json
{
  "permissions": {
    "deny": [
      "Read(./.env)",
      "Read(./.env.*)",
      "Read(./secrets/**)",
      "Read(./config/credentials.json)",
      "Bash(curl *)"
    ]
  }
}
```

**Comment on the syntax.** The rules are well formed. The first two deny reads of `.env` files, the third covers the `secrets` directory, the fourth covers the credentials file, and the last blocks `curl` commands. `permissions.deny` is the right key for them, since it lists the tool uses that Claude Code blocks.

**Comment on the `Read` lines.** The description promises more than these rules enforce. Read and Edit deny rules cover Claude's built-in file tools and some Bash commands, `cat .env` being one. They do not cover a script that opens files on its own, and they do not cover a command that reads files without naming them. `grep -r pattern .` is such a command: `.env` appears nowhere in it, yet it can still reach the file. If you want the operating system to enforce the restriction, enable the sandbox as well.

**Comment on `Bash(curl *)`.** A `Bash` deny rule is compared with the command as Claude writes it. A call written as `/usr/bin/curl` gets past this rule, and so does one wrapped as `sh -c 'curl …'`.

**Verdict.** The rules can be merged. Please reword the description to say that they restrict the file tools, some Bash commands and commands written as `curl`, and open a follow-up for enabling the sandbox.